**Q: Embarrassing confession: I haven't touched my books in a few months. Can Claude dig me out?**

A: Catching up is one of the uses Anthropic described for the QuickBooks in Claude plugin, launched with Intuit on December 8, 2026. If you have fallen a few months behind, you can ask Claude to use the plugin for three jobs. It can work through your bank feed and categorize the backlog of transactions. It can match transactions to invoices and bills. It can also reconcile your accounts against your bank statements, which means checking that your books match your bank activity. One suggested prompt is "Catch me up on my books for November." You review and approve the changes before they are saved.